# Design note: models and execution paths for an async tools agent

Our agent runs long test jobs through async tools on the Claude Messages API. It replies to a slow call with a running result (`status: "running"`), declares the wait tool that Claude calls while idle, and sends late results when jobs progress or finish. This note records how that choice constrains other features.

## Every participating model must support async tools

The following rules apply once a request has the wait tool, a running result, or a late result.

- **Explicit server-side fallback.** One model in `fallbacks` without async tool support makes the request return a 400 error, so we check the whole list.
- **Default fallback.** With `fallbacks: "default"`, the API passes over models that lack support. When that leaves no fallback for the refusal's category, the refusal stands, so our loop must still handle refusals.
- **Client-side fallback.** Any model that our own code switches to needs support as well.
- **Advisor tool.** It's supported, provided that the advisor's `model` supports async tools. If it doesn't, the result is a 400 error.

Because the wait tool alone triggers these rules, they hold from our first request, before any call has gone async.

## Which calls can be async

Server tools, the MCP connector, and programmatic tool calling can share a request with async tools, with limits. Their own calls can't be async. We therefore keep the test runner as a custom tool that Claude calls directly. The `thread` field is likewise supported only with limits, which we'll review before sending it.

## No batches

Batch processing isn't available for this agent. In a batch, either the wait tool or a `status` on a `tool_result` makes the request end with an `errored` result.